**Troubleshooting `ant` output: ignored flags, extra results and stray quotes**

These entries cover the Anthropic CLI (`ant`), the shell tool for the Claude API.

**An interactive screen opens and my `--transform` has no effect.**
You ran a list command at a terminal without `--format`. In that situation list and retrieve commands start `explore`, an interactive TUI, and versions before 2.17.0 do the same for `stream`. For lists and streams, `explore` skips `--transform` (the GJSON field selector), `-r` and `--max-items`. Name a format on the list to get your flags back:

```sh
ant beta:agents list --transform '{id,name,model}' --format json
```

**I set `--limit` and still received more results than that.**
`--limit` is the server's page size, and `ant` keeps fetching pages on auto-paginating list endpoints. Set `--max-items` to stop at a total.

**I want a live `stream` to show each event on arrival.**
Run the command with `--format yaml`, and remove `-r` if it is present.

**My shell variable contains quotation marks.**
A string picked with `--transform` needs `-r` (long form `--raw-output`) to print bare. The flag follows jq semantics: it drops the quotes when the transformed result is a string.

**A string taken from an error response is still quoted.**
Error responses are shaped by their own pair of flags, `--format-error` and `--transform-error`, which mirror `--format` and `--transform`. The `-r` flag unquotes a string chosen with `--transform-error` only in `ant` 2.7.0 or later, so an older CLI needs an upgrade for that.